**We have ZDR on the Claude API and are adding Claude Teams or Claude Enterprise seats, plus Claude for Excel. Does ZDR carry over to those?**

It doesn't. The Claude Teams and Claude Enterprise product interfaces are not eligible for zero data retention (ZDR), and Claude for Excel is not currently ZDR-eligible either. A legacy zero data retention (Legacy ZDR) arrangement for API traffic doesn't extend to them.

There is a single exception among those interfaces: Claude Code on Claude Enterprise has its own ZDR offering, separate from Legacy ZDR. It's limited to qualified Claude Enterprise accounts, and Anthropic must enable it separately. For the latest eligibility of Claude for Excel or any other product, refer to your contract terms or your Anthropic account representative.